**`temperature` below the default: two options on upgrade**

`temperature` could be lowered on models that accept non-default values, such as Claude Sonnet 4.6, to make output more consistent. Claude API version `2026-10-21` removes the parameter, the request samples at the default of 1.0, and no other setting restores the effect. A request that depends on a non-default value has two paths: stop sending the parameter and accept default sampling, or stay on `anthropic-version: 2023-06-01` for that request.